**`--profile` outranks two environment variables in the latest `ant`**

`--profile` picks the named profile that an `ant` command uses when calling the Claude API. With the latest version of the CLI, the flag takes precedence over `ANTHROPIC_API_KEY` and over `ANTHROPIC_AUTH_TOKEN`, so the chosen profile applies even if either variable is set. In this example, `staging` stands for a profile name:

```bash
ant models list --profile staging
```